**Q: When I check an offer with the /comp-analysis skill from Anthropic's HR plugin, I figure I should give it equity and bonus as well as salary. Is that what it recommends?**

It is, and it adds benefits to your list. One of the skill's tips is titled "Total comp, not just base" and says: "Include equity, bonus, and benefits for a complete picture." Base salary is only one of the four components of total compensation in the skill's framework, alongside equity, bonus and benefits. The framework notes that benefits such as health, retirement and perks are harder to quantify, but the tip still names them as something to include. The skill is part of anthropics/knowledge-work-plugins.